**`on-work.py` in the Archil EDGAR demo**

`on-work.py` is the per-session script of the Archil EDGAR demo in anthropics/claude-quickstarts. The demo's control plane is a normal self-hosted environment, which acts as a work queue that a host process polls with `ant beta:worker poll`. Once for each claimed session, `on-work.py` creates an Archil sandbox, mounts the data disk at `/mnt/edgar` in shared mode, checks out the session's report directory, and runs the worker until the session idles:

```sh
archil mount --shared
archil checkout reports/<session>
ant beta:worker run
```

It then checks the directory in, unmounts the disk and deletes the sandbox.